**What proof does Anthropic want before approving a file host for my Claude connector? We have `*.downloads.example.com` in mind, which presumably covers the bare name too.**

It doesn't cover it. If you use `downloads.example.com`, add it as a separate host. For the wildcard itself, the domain must be yours, and you must control every name under it.

In general, Anthropic approves a file host (one that Claude sends files to or gets files from) once it can confirm that you control it. For a host on your MCP server's own domain, the request alone is enough. For a different domain of yours, your own website or documentation has to show that the domain belongs to you.